The S3 reference adapter (`S3SessionStore`) for the Claude Agent SDK for Python, which keeps session transcripts as part files in a bucket, requires four IAM actions on the bucket/prefix: `s3:PutObject`, `s3:GetObject`, `s3:ListBucket` and `s3:DeleteObject`. Granting them is one of the items to work through before production use, since the adapter is reference code that you copy into your project and is not maintained as production code.